**Keep, Weaken, Inline or Delete: A Decision Guide for Tidying a Proof**

The Presentation Pass Prompt in Anthropic's math-olympiad plugin gives an agent rules for rewriting a proof that is already verified correct. Four of its rules settle what happens to each piece of the draft.

*Was this machinery built only to locate the key step?* If so, test whether it can be thrown away. With the key step in hand, a 3-line argument may exist. The prompt's classic instance is a long case-bash that falls apart in hindsight once the invariant is seen.

*Is this bound or construction stronger than the problem needs?* If so, weaken it. Given a double exponential and a linear function that both work, choose the linear one, since readers who meet the heavier tool will wonder what it is hiding. Each tool should be as strong as the claim it proves.

*Does this step verify without illuminating?* If so, delete it. Discovery leaves behind sanity checks, dead ends that were backed out of, and remarks like "note that X (we won't use this)". The test is whether the proof "still compiles in the reader's head" with the paragraph gone. When it does, the paragraph goes.

*Should this lemma stand alone?* The answer depends on use and on length:

| Situation | Decision |
|---|---|
| Used once, and its proof is at most 3 lines | Inline it |
| Used twice | Keep it standalone |
| Its statement alone clarifies the structure, even with a 1-line proof | Keep it standalone |

A lemma that stays standalone receives a descriptive name, such as "Combinatorial dimension bound", instead of "Lemma 2".